**Watching tool arguments arrive in a Ruby stream**

To show a tool call's JSON input as it comes in, start the request with `client.messages.stream` in the Anthropic Ruby SDK and include your tools, such as the `Anthropic::BaseTool` subclass `GetWeather`, under `tools:`. Each new fragment is available as `partial_json`, and everything received up to that moment is available as `snapshot`. Both belong to `Anthropic::Streaming::InputJsonEvent`. The parsed calls come from a different place, the `Anthropic::ToolUseBlock` entries in `stream.accumulated_message.content`.

```ruby
stream = client.messages.stream(
  model: "claude-sonnet-5-6",
  max_tokens: 1024,
  tools: [GetWeather.new],
  messages: [{role: :user, content: "What's the weather in San Francisco, CA?"}]
)

stream.each do |event|
  case event
  when Anthropic::Streaming::InputJsonEvent
    print(event.partial_json)
  end
end

tool_uses = stream.accumulated_message.content.grep(Anthropic::ToolUseBlock)
```